In a project-management assistant, a user connects her issue tracker halfway through a conversation. The backend stores her login in a new credential store and tries to add that store to the conversation already in progress. The update request is rejected.

The backend uses Claude Managed Agents, where the credential store is called a vault and is attached to a session through the `vault_ids` field. That field can be set only at session create time. Session update does not accept it, and the SDK docstring says: "Not yet supported; requests setting this field are rejected".

To put the new vault to use, the backend creates a new session and sets `vault_ids` in the create request. For later conversations, the team should work out which vaults a session needs before creating it, and keep `vault_ids` out of every session update call.